Frontend, backend, testing and deployment can each be assigned to a separate Claude instance. One AI coding platform works this way: it has a Claude instance for frontend work, a second for backend logic, a third devoted to testing and a fourth in charge of deployment. Anthropic's customer case study calls this arrangement multi-agent orchestration, and the company that built it is Emergent.